**Filling in a design comparison**

The developer of a beekeeping app is comparing ways to let Claude read hive-scale readings from a remote server. Her table has two blank cells for the option that needs no client code: release status and data handling.

That option is the MCP connector, which connects to remote Model Context Protocol servers without a separate MCP client. For status, she writes "beta": it is in beta on every model, in both the Messages API and Managed Agents (Microsoft Foundry lists only the Messages API).

For data handling, the connector is not eligible for zero data retention (ZDR) and not eligible for HIPAA. These terms apply to `/v1/messages` requests that include `mcp_servers`. Data exchanged with MCP servers, including tool definitions and execution results, is retained according to Anthropic's standard data retention policy.